A travel-booking assistant built on the Claude API gives Claude two functions it can call, one for searching flights and one for looking up existing reservations. A customer asks about next week's trip, and Claude keeps running the flight search when the developer wanted the reservation lookup.

In Claude API tool use, calling tool A in place of the intended tool B most likely points to ambiguous tool descriptions. The fix is to sharpen them so that they differ in WHEN each tool should be used, not only in WHAT it does. "Gets flight information" could describe both functions. A sharper pair reads "Use when the customer wants to find or price a new flight" and "Use when the customer asks about a trip already booked." Each description now names the situation that calls for that tool.